With a plan agreed for comparing latency changes on a Claude API workload, three jobs come before caching is measured and before the sweep over model, effort and thinking. Someone runs the current setup (the baseline), writes down five decision rules, and prices the plan while holding back the closing re-run. Together these jobs make up the second stage of the measured latency search.